A freelance developer is deciding whether to pay for a run that would restructure a client's multi-agent chatbot, and she wants to see what the finished paperwork looks like first. The GitHub repository anthropics/single-agent-loop-kit keeps one such document at `examples/support-desk/example-run/plan/PLAN.md`. It is the "Single loop plan" written by an audit dated 2026-10-08 for the support-desk example, a system belonging to a made-up retailer. The plan holds a verdict for each subagent, the eval and the worklist.

She will not find scores in it. The measured results were removed after the run, and the example-run README has the command that prints them from the recorded logs. That README also advises reading the example run after doing one's own audit, not before, because the plan gives away the verdicts.